`2023-06-01` and `2026-10-21` are two Claude API versions with different rules for the sampling parameters `temperature`, `top_p` and `top_k`. Version `2023-06-01` still has all three and leaves acceptance to the model named in the request. Version `2026-10-21` rejects them whichever model is called. These server-side rules are separate from the `anthropic` Python SDK 1.x, which removed the three names from its method signatures while sending `2023-06-01`.